# Decision guide: whose spend limit to change, and how

This guide is for Claude Enterprise administrators. The Spend Limits API used here is not offered to Claude Platform (Claude Console) organizations.

**Where to start.** Use the cost endpoint of the Usage and Cost Analytics API to pick candidates, since it totals spend across a date range and can group by member. Check each candidate's applicable cap afterward with `GET /v1/organizations/spend_limits/effective`.

**If the question is who has spent most this month,** request month-to-date spend. In the Python SDK, `starting_at` marks the month's first day, and the result is one row per member, ordered from highest spend by default:

```python
cost_rows = client.beta.organization.analytics.cost.list(
    starting_at="2026-06-01T00:00:00Z",
    actor_types=["user_actor"],
    group_by=["actor"],
    limit=1000,
)
```

**If the question is whose usage has surged,** gather 2 weeks of daily rows and group them on `group.actor.user_id`. Flag members whose last 7 days outrun the previous 7 by a multiple such as three. Then contact them or change the cap with `POST /v1/organizations/spend_limits`.

**If a member is nearing the cap,** step in before they are blocked:

- With an increase request pending (the member has asked for a higher limit), you can approve it and supply the new cap yourself.
- To raise the cap directly, call `POST /v1/organizations/spend_limits`.
- To learn more first, contact the member.

An approval looks like this:

```python
client.beta.organization.spend_limits.increase_requests.approve(
    "slir_01AbCdEfGhIjKlMnOpQrSt", amount="75000", suppress_notification=True
)
```

**If the request should be refused,** send the same request ID to `POST /v1/organizations/spend_limit_increase_requests/{id}/deny`.